# How Bash, Code Execution and Browser Tools Are Identified in the Beta Claude Messages API

A tool entry in a request to the beta Claude Messages API (`POST /v1/messages`) can carry two identifying fields. The `type` selects a dated version of the definition. The `name`, where one exists, is what the model uses to call the tool and what appears in `tool_use` blocks.

For the shell tool, `type` is either `bash_20241022` or `bash_20250124`, and `name` is `"bash"` in both cases. Code execution comes in four versions: `code_execution_20250522`, `code_execution_20250825`, `code_execution_20260120` and `code_execution_20260521`. Each of the four takes the fixed name `"code_execution"`. Moving between versions therefore changes the `type` string and leaves the name alone.

The browser toolset follows a different pattern. One `tools[]` entry of type `browser_toolset_20260801` declares the whole browser tool family, and that entry has no `name` field. Its optional fields include `cache_control` and `configs`.

```json
[
  {"type": "bash_20250124", "name": "bash"},
  {"type": "code_execution_20260521", "name": "code_execution"},
  {"type": "browser_toolset_20260801"}
]
```

These objects belong to the `BetaToolUnion` type, so they are also valid outside the request's `tools` array. A `tool_addition` block, which makes a tool available partway through a conversation, can hold a `tool_definition` object whose `definition` is any of the entries above. Defining a tool inline this way comes under the `inline-tools-2026-09-15` beta. Such blocks can also appear in the `tool_changes` of a compaction block, the block that summarizes earlier context.